**Every support bot needs intent detection up front, or so I learned years ago. Should a classifier be standard in my Claude build as well?**

Treat it as conditional. A separate intent classifier is worth considering when a Claude support chatbot handles incredibly varied tasks. Its job is to route the initial customer query toward a specialized conversation. That routing has a price: the method requires an additional call to Claude, and the extra call can increase latency. If your bot's tasks aren't that varied, the reason for adding the classifier doesn't apply. Even as complexity grows, first consider optimizing your prompts through prompt engineering and adding tools, which can include prompt chains, before you add this layer to the architecture.